"99 percent of the time Claude got it on the first try" is how one founder described his own experience setting up third-party services, including Sentry for logging and Amplitude for analytics. In the remaining one percent, he said, a clearer prompt and a few more tries produced what he wanted. He had also worked through the Apple Developer Program with Claude's step-by-step guidance, using screenshots when stuck. The estimate comes from Kostiantyn Vlasenko, creator of Respiro, in an Anthropic profile dated May 1, 2026.